The `compaction` block is the summary that threshold compaction (beta, enabled by the `compact_20260112` edit) produces in the Claude API. On a message thread, an append-only conversation continued by response `id`, the block has strict placement rules. It belongs in an `assistant` message, and no messages may come before that message. The request also must not finish on an `assistant` message holding anything other than the block. Breaking either rule might get the request served but not stored, so the following continue request returns a 404 error.

```json
"messages": [
  {
    "role": "assistant",
    "content": [{ "type": "compaction", "content": "[summary text]" }]
  }
]
```